`ANTHROPIC_AUTH_TOKEN` loses to `ANTHROPIC_API_KEY` when a Claude API client finds both environment variables set. Some older major versions of the Claude SDKs send both headers. The consequence is that a stale API key causes 401 `authentication_error` even though the token is valid. Unset whichever variable you do not mean to use. To authenticate with the token, remove the key:

```bash
unset ANTHROPIC_API_KEY
```